A business-school student is writing about how much time small firms lose to paperwork and wants a documented example. Qonto, which handles banking and bookkeeping for European businesses, offers one. According to Forrester's analysis for Qonto's customers, financial admin cost those customers up to 8 hours each month. Anthropic's case study on Qonto shows where the time went before Qonto launched its AI agents. An owner running payroll ended the month with 15 or 20 pay slips and made one manual transfer per slip. Client lists sat in a CRM or spreadsheet, and each invoice was re-keyed into Qonto one at a time. Insight was lost as well: cash flow lived in hand-built spreadsheets while account data went unused for decisions. Sophie Cornay of Qonto's AI Lab said, "It's not only the action, it's the volume of actions."